Marisol runs a small ceramics shop online and has heard that a colleague added something to Claude to help with search visibility. She wants to find it herself, and she wants to know who built it before she adds anything.

The plugin she is looking for is Website SEO Audit. It is listed in the Claude marketplace at claude.com/marketplace/plugins/website-seo-audit. SEO stands for search engine optimization, the work of helping a site show up in search results such as Google's. The listing names Pagespool as the maker, so Pagespool is the developer behind the plugin. It is filed under two categories, Marketing and Websites. The page also carries an "Add to Claude" link, which opens in a new tab.